**Q: What's the complete list of events that should end a streaming `foreach` over a Claude Managed Agents session in the PHP SDK?**

There are two exits. The first is conditional: a `session.status_idle` event ends the loop when its stop reason type isn't `requires_action`, since that value means the session is waiting on you and streaming must continue. The second is unconditional: `session.status_terminated` always ends the loop, with no stop reason check.

```php
foreach ($stream as $event) {
    // handle the event

    if ($event->type === 'session.status_idle' && $event->stopReason->type !== 'requires_action') {
        break;
    }
    if ($event->type === 'session.status_terminated') {
        break;
    }
}
$stream->close();
```

Here `$stream` is the result of `$client->beta->sessions->events->streamStream()`. Whichever exit fires, `$stream->close()` runs after the loop.